**A news digest that borrows the reporters' sentences**

Imagine a digest tool, upgraded from Claude Fable 5 to Claude Fable 5.1, whose summaries now include lines identical to the articles with no indication that they are quoted. The newer model is more prone to this when it summarizes documents. Showing it what a good answer looks like addresses the problem: a sample request, the right response to it, and one sentence giving the reason that response is right. Together these form one complete example, and it belongs in the system prompt.